Toolpath check is the last column on the internal sheet of the quote-build skill in the Claude for Manufacturing plugin. It applies to the CAM path only, the method that generates toolpaths in Fusion and verifies them against the region each operation is meant to cut. The column shows the result per operation. The alternative entry, for hours computed from features without that check, is "not run — feature path".